After the last section was filled in, an example form made by Claude in Claude.ai turned the user's entries into a formatted prompt, ready to copy or download and hand to Claude for workflow recommendations. Along the way, ticking a checkbox opened a text field, back and continue buttons handled navigation, and a bar with a percentage tracked progress. These features belonged to the Nonprofit Workflow Improvement Assessment artifact in Claude Academy's workflow improvement planner.